Lena inherited an account last week and meets the customer tomorrow. She doesn't know who will be in the room, what her predecessor discussed with them, or which deals are still open, and she has no list of questions yet.

The `/call-prep` skill in Claude's Sales plugin is made for this. A skill is a saved set of instructions for one task, and the Sales plugin adds several ready-made ones. With the plugin added, Lena opens any chat and types:

```
/call-prep
```

Claude produces a pre-call brief for the upcoming meeting. The brief covers the attendees, the account history, prior call context drawn from transcripts, the status of open opportunities, and suggested discovery questions she can bring to the conversation.